Measurable headroom is the test for going all the way up on Claude Opus 4.7. If a code-review agent at `xhigh`, where coding and agentic work begins, still has room to improve on your evals, `max` is warranted, and otherwise it is not. In the other direction, keep `high` as the minimum for most work that depends on intelligence, and pick `medium` when cost is the sensitive factor. These values are levels of the effort parameter, `output_config.effort` in the Messages API.